Which step costs money when a team uploads a slide-deck PDF, checks the file list, asks Claude about the PDF and finally removes it? Only the third. The upload, the listing and the deletion are file operations, and those are free. The question is a Messages API request that uses the PDF's content, and that content is billed as input tokens. This split between free file operations and token-billed content is how the Claude Files API is priced.